Section 6(d) of the GNU GPL v3.0, reproduced for FFmpeg 7.0.2 in the third-party notices of the anthropics/skills repository, addresses object code offered from a network server. The Corresponding Source, which is the source code needed to generate, install, run and modify the work, may sit on a different server operated by the conveyor or by a third party. That server must support equivalent copying facilities, and clear directions next to the object code must say where to find the Corresponding Source. Whichever server hosts it, the conveyor remains obligated to keep it available for as long as needed to satisfy these requirements.